Model IDs on Claude Models on Google Cloud depend on the model generation. From Claude 4.6 onward, the Anthropic managed and Google managed offerings both accept the Claude API ID. For earlier models, Claude Models on Google Cloud (Anthropic managed) keeps the Claude API ID, while Claude Models on Google Cloud (Google managed) swaps the hyphen preceding the snapshot date for `@`:

```text
Anthropic managed: claude-haiku-4-5-20251001
Google managed:    claude-haiku-4-5@20251001
```